Before a software review meeting, an IT administrator at a university has to report how many separate operations a proposed Claude add-on exposes and what areas they touch. The add-on is the Adobe Workfront plugin in the Claude marketplace, and its listing names each of its tools. There are 24 in total, and their name prefixes sort them into two groups. Twenty begin with `approvals_`, such as `approvals_get_approval_info` and `approvals_list_templates`. The other four begin with `planning_`, such as `planning_get_workspace`. She can therefore tell the meeting that the Adobe Workfront plugin lists 20 approvals tools and 4 planning tools, with the approvals group making up most of the list.